An IT technician at a regional chain of tutoring centers maintains an older Zoom app and needs to know who in the organization has to approve each of its permissions. The app was created before granular scopes, so it uses classic scopes, Zoom's legacy OAuth permissions. According to the zoom-oauth skill in the partner-built Zoom plugin, classic scopes come in three levels. User-level scopes give access to an individual user's data. Admin-level scopes give account-wide access and require the admin role. Master-level scopes are for master-sub account setups and require the account owner. So a tutor's own data falls under the user level, anything spanning the whole account needs an admin, and a master-sub arrangement needs the owner. The full list is at https://developers.zoom.us/docs/integrations/oauth-scopes/.